Clicking a name in a theater company's staff portal should open a card with that person's saved Claude instructions, even when there is nothing to show. The current code downloads the whole list and finds some people missing. In Claude's Compliance API, the user preferences endpoint (beta, Claude Enterprise only, scope `read:compliance_user_data`) has two parameters that help. `include_unset=true` lists every current member, returning `null` for values that are unset or withheld. `user_ids[]` accepts up to 10 user IDs and narrows either the default list or the full one. Together they fetch a single card:

```bash
curl --fail-with-body -sS -G \
  "https://api.anthropic.com/v1/compliance/organizations/91012d09-e48b-438e-a489-1bebfd8fa6f9/user_preferences" \
  -H "x-api-key: $ANTHROPIC_COMPLIANCE_ACCESS_KEY" \
  -H "anthropic-version: 2026-10-21" \
  --data-urlencode "include_unset=true" \
  --data-urlencode "user_ids[]=user_01WxYzAbCdEfGhJkMnPqRsTu"
```

A `null` on the card may mean withheld, so the portal should not label it "none saved".